`claude-3-5-haiku-20241022` was deprecated on December 19, 2025 and retired on February 19, 2026 on Anthropic-operated platforms, which include the Claude API. `claude-3-7-sonnet-20250219`, deprecated earlier on October 28, 2025, was retired that same February 19. On that date Anthropic also deprecated `claude-3-haiku-20240307`, whose retirement came on April 20, 2026. All three are Retired, so they are unavailable and requests to them fail. Partner-operated platforms such as Amazon Bedrock follow their own schedules.